To save effort, the developer of a podcast-editing assistant on Claude Haiku 5.5 joins two strings after each tool round: whatever the host typed meanwhile, and the app's own note about remaining render time. Both travel in one block.

On Claude Sonnet 5.5 and Claude Haiku 5.5, these two kinds of text need separate homes in the Messages API, and a notice must never share a block with the user's words. The host's words go in a `text` block after the last `tool_result` in the `user` message. The application's notices, such as reminders, go in a `role: "system"` message after that `user` message:

```json
[
  {
    "role": "user",
    "content": [
      { "type": "tool_result", "tool_use_id": "toolu_01", "content": "Silence trimmed" },
      { "type": "text", "text": "Cut the intro music shorter too." }
    ]
  },
  { "role": "system", "content": "The render queue closes in 10 minutes." }
]
```